Turning a ticket into an implemented solution without anyone transferring information by hand is the aim of a workflow at the financial operations company Ramp. An AI assistant linked directly to Ramp's project management systems retrieves a ticket's context, grasps what is required and writes the implementation. Anthropic's customer story names the workflow ticket-to-code automation and identifies the assistant as Claude Code.